A denial from Inference hooks can repeat through the rest of a conversation. Every request sent to a Claude Enterprise organization's AI security server includes the whole conversation, so the denied message travels along with each later one. A server that evaluates the entire transcript denies those later requests as well. The user continues by removing the denied content from what the app sends next, and that includes any file that Claude would read again.